**Why a nonprofit should not summarize its data first**

Patterns that run across a whole dataset can disappear when only a sample or a summary is shared. A nonprofit that gives Claude every record, all 500 rows of participant outcomes if that is what exists, lets it detect trends and compute metrics directly. Untidy spreadsheets, gaps in the data and mixed file formats are things Claude can work with. The recommended practice for an impact report is therefore to upload raw data instead of pre-summarized reports.